**Q: The permission prompt for artifact data edits looks different in my terminal now, and in VS Code I sometimes can't find "don't ask again." Is something broken?**

Both changes were deliberate and came in Claude Code 2.1.268, released September 10, 2026. In the terminal, the permission prompt for artifact data edits became a card that shows the document count and who can open the artifact. In the VS Code extension, some artifact permission prompts started leaving out the "don't ask again" choice, which matched how the terminal handles them. The VS Code change covers some artifact prompts, not all of them, so the missing option depends on which prompt you're looking at.